Version 0.136.0 of the Anthropic TypeScript SDK, released on 2026-10-20, made the client yield server-sent events whose event names it does not recognize. Its tool helpers began accepting every tool definition field. The release also added workspace rate-limit updates to the Admin API, and it added `data_refreshed_at` and `has_more` to analytics report pages.